# The ShipBob Connector's Tools for Stock, Orders and Account Data

Through the ShipBob connector in the Claude marketplace, Claude works with live data from a merchant's ShipBob account. The coverage is orders, inventory, products and shipments, for all of the account's channels and fulfillment centers. The connector exposes this data as tools, which are named operations that Claude can call, and most tool names begin with the area that they belong to.

Eight tools start with `inventory-`. They come in four pairs, since each base tool has a second form ending in `-by-inventoryid`:

```
inventory-get-inventory
inventory-get-inventory-by-inventoryid
inventory-get-inventory-level
inventory-get-inventory-level-by-inventoryid
inventory-get-locations
inventory-get-locations-by-inventoryid
inventory-get-lots
inventory-get-lots-by-inventoryid
```

Six tools start with `orders-`. Two of them stand alone: `orders-get-shipping-method` and `orders-get-store-order-json-by-orderid`. The remaining four are two log tools and two timeline tools:

```
orders-get-logs-by-orderid-shipmentid
orders-get-logs-by-shipmentid
orders-get-timeline-by-orderid-shipmentid
orders-get-timeline-by-shipmentid
```

No tool name begins with a shipments prefix. The word `shipmentid` appears only in those four order tools.

Three further tools sit outside the inventory, order and product groups, and none of them shares a prefix with another tool. They are `channels-get-channel`, `ask-analytics` and `billing-get-invoices`. Among all the tools that the connector lists, `ask-analytics` is the only one without `get` in its name.